**Is moving an MCP tunnel to our new CA a one-way trip?**

Not always. A Claude Enterprise MCP tunnel running on a certificate authority (CA) and key you supplied can return to the old CA under two conditions: the old CA is still active, and it has more than 90 days left.

On Helm, put the old Secret's name back in `certificates.caSecret`, run setup again as you did when issuing, and repeat the check and restart using the old `ca.crt`. On Docker Compose, redo the issue and check steps with the old CA's files, including the copy to each added host.

Complete all of this before anyone revokes the new CA, and leave the old one unrevoked. Last, revoke the unused certificate and, on Helm, delete the new Secret.